Only the first item of each reply gets inspected by a board-game rules helper, and so it misses some of Claude's rulebook lookups. The skipped replies begin with a sentence of text.

A Claude API response differs depending on whether Claude uses a client tool, which the app runs, or a server tool, which Claude runs internally. A client tool call shows up as `stop_reason: "tool_use"` together with one or more `tool_use` content blocks, and a `text` block can precede them:

```json
{
  "model": "claude-opus-5-6",
  "stop_reason": "tool_use",
  "role": "assistant",
  "content": [
    { "type": "text", "text": "I'll check the rulebook." },
    {
      "type": "tool_use",
      "id": "toolu_01",
      "name": "search_rules",
      "input": { "topic": "trading" }
    }
  ]
}
```

The helper should read `stop_reason` and then scan the entire `content` array for every `tool_use` block.